# Decision guide: is a Managed Agents webhook the right tool?

Claude Managed Agents webhooks are POST requests that Anthropic sends to your HTTPS endpoint when a Managed Agents resource changes state. The situations below show where they fit.

**You want to hear about state changes without keeping a connection open.** Webhooks suit this need. They are the alternative to holding an SSE (server-sent events) stream or polling for changes.

**You want an outside event to start an agent session.** This feature does not do that. Its notifications go from Anthropic to you and concern session and vault state. To launch a session on a GitHub push, write a normal handler for GitHub's webhook and call `sessions.create()` from it. No Anthropic-specific wire format applies to that inbound request.

**You need to react to a particular resource.** Branch on `event.data.type`, then read the ID field named for the resource. With the Anthropic Python SDK's beta methods, a `session.status_idled` event leads to a fetch:

```python
session = client.beta.sessions.retrieve(event.data.session_id)
```

For `vault_credential.refresh_failed`, the relevant field is `data.vault_credential_id`, which you might pass to an on-call alert.

**You care about only a few kinds of event.** Subscribe the endpoint to those `data.type` values alone, since it is sent nothing outside its subscriptions.

**You want to create endpoints from a deployment script.** That is not possible yet, as no programmatic endpoint-management API exists. Plan for a manual step in the Console under Manage -> Webhooks, which is also where the signing secret is rotated.